**Q: My terminal has `ANTHROPIC_API_KEY` exported for other projects. Does that matter when I run Docker Compose commands for self-hosted Claude Managed Agents?**

Yes. Compose passes the values of `ANTHROPIC_BASE_URL`, `ANTHROPIC_API_KEY`, and `ANTHROPIC_AUTH_TOKEN` from your terminal to your server, and the server uses them for model calls. A key or URL exported for another project would end up in those calls.

Clear all three in the terminal where you run Compose commands:

```bash
unset ANTHROPIC_BASE_URL ANTHROPIC_API_KEY ANTHROPIC_AUTH_TOKEN
```

During a rollback, do this before you replace the new stack with the old one. Do it again when you later turn idle cleanup (the deletion of long-idle sessions' `/workspace` files) back on with `docker compose up --build -d`.